Ibrahim audits cloud resources for a shipping firm and wants to record which release of Anthropic's setup template each registered bucket matches. He had planned to ask the engineers who configured each bucket to remember.

The External Storage object in the Claude API (beta, `anthropic-beta: efs-2026-10-01`), which represents a bucket in the organization's own cloud account, already reports this. Its `setup_template_version` field is the version of Anthropic's setup template whose IAM role names the storage was found to use at activation.

The field is a string or null, and null means that no version was recorded. That is the case for storage that hasn't been activated yet and for storage that isn't on S3. Ibrahim should therefore expect null in the response to `POST /v1/organizations/external_storage`, since new storage is saved as `pending_configuration`, and also for the firm's Google Cloud Storage buckets.